**Q: I added `**/traces/` to `.gitignore` for my `/claude-api build-eval` eval and called it done. That covers all the generated stuff, yes?**

Not quite: three more entries belong there. The claude-api skill's recommended `.gitignore` for an eval built with `/claude-api build-eval` also lists `report.html`, `state.json` and `trajectory/`. The full set is:

```gitignore
**/traces/
report.html
state.json
trajectory/
```

Together these lines keep derived and bulk output from `.claude/hillclimb/<flow>/`, the eval's output directory, from being committed. `report.html`, for example, is the rendered eval report, which a teammate can regenerate with the report builder. What remains in the commit is the runner, the inputs, the grader and the rest of that directory.